An escape room chain has a Go booking assistant and a new MCP server, a remote service holding its room availability tools. The developer knows that connecting the two on the Claude API is a beta feature, and she is about to guess at a string to switch it on.

No guess is needed, because the Go SDK ships a constant for the MCP connector beta: `anthropic.AnthropicBetaMCPClient2025_11_20`. It belongs in the `Betas` slice of `anthropic.BetaMessageNewParams`, and the request is sent with `client.Beta.Messages.New`.

```go
response, err := client.Beta.Messages.New(ctx, anthropic.BetaMessageNewParams{
    Model:     "claude-opus-5-6",
    MaxTokens: 16000,
    Betas:     []anthropic.AnthropicBeta{anthropic.AnthropicBetaMCPClient2025_11_20},
    // MCPServers, Tools and Messages follow
})
```

The constant enables the beta, and the request still needs both halves of the connector: a server definition in `MCPServers` and a `BetaMCPToolsetParam` in `Tools` naming that server.